**Q: I got a new laptop and imported my Claude Desktop export from the old one. My projects came over, but my scheduled tasks aren't running and my skills are off. Did the import fail?**

The import worked as designed: tasks, plugins and skills arrive turned off.

Claude Desktop v4.23118.0 (2026-11-05) widened what Import brings over when the managed key `claudeAiImport` has `enabled` set. From another device's export, it brings attached files, projects and their files, memory, scheduled tasks, saved skills, uploaded plugins, some app preferences and local MCP servers. It does so once you confirm that the export is your own. Sign-ins and the servers' variable values aren't part of an export, so those don't come across.